**Q: Our script lists organization webhooks on the Claude API, and somebody set `limit=0`. I assumed that returns nothing, or maybe everything. Which is it?**

Neither. On the beta endpoint `GET /v1/organizations/webhooks`, a `limit` of `0` means 20 items per page. It is also the default, so omitting the optional `limit` query parameter gives you the same page size of 20. The parameter has a minimum of `0` and a maximum of `100`. To get the largest page, ask for 100:

```bash
curl "https://api.anthropic.com/v1/organizations/webhooks?limit=100" \
    -H 'anthropic-beta: webhooks-2026-10-07' \
    -H "Authorization: Bearer $ANTHROPIC_API_KEY"
```

When an organization has more endpoints than fit on one page, the response's `has_more` field is `true`.